Marcus, a portfolio analyst, is starting a proposal for a prospect whose money sits in several accounts at different providers. He needs each account kept separate, including any limits on withdrawing from it.

The analyst handoff template in the prospect-intake skill of Anthropic's Claude for Financial Advisors plugin covers this in its first section, Per-Account Line Items. One block is repeated for every account. Each block opens with the account type/registration and the custodian/provider. It then gives the statement/export date and the restrictions, such as in-service withdrawal rules or vesting, or "none noted". A holdings table follows, with one ticker or fund name per row:

```markdown
| Holding | Shares/Units | Value | Cost Basis | Fees |
|---|---|---|---|---|
```

A prospect with three accounts gets three blocks, so Marcus can read each account's date and restrictions directly above its holdings.